`role_ids` and `rbac_group_id` are the group-related fields to read from the Admin API since Claude API version `2026-10-21`. RBAC (role-based access control) groups stopped returning `roles`, which `role_ids` replaced. RBAC group members stopped returning `group_id`, which `rbac_group_id` replaced. The second replacement also covered the response that the Admin API sends back when a member is removed from an RBAC group.